Account Authorization, also called Server-to-Server (S2S) OAuth, is the Zoom flow that the zoom-oauth skill assigns to backend automation with no user interaction. The skill belongs to the partner-built Zoom plugin for Claude in the anthropics/knowledge-work-plugins repository. An app obtains a token by posting the `account_credentials` grant type and its account ID to Zoom's token endpoint, with its client ID and client secret Base64-encoded in a Basic header:

```bash
POST https://zoom.us/oauth/token?grant_type=account_credentials&account_id={ACCOUNT_ID}

Headers:
Authorization: Basic {Base64(ClientID:ClientSecret)}
```